**Should I leave the sample files from `init_skill.py` in place in case the skill needs them?**

No, remove the ones the skill doesn't need. `init_skill.py` is the initialization script in the skill-creator skill from Anthropic's financial-services repository, and it generates a template directory for a new skill. It creates example files in `scripts/`, `references/`, and `assets/` to demonstrate the structure, but skill-creator notes that most skills won't need all of them. Its instruction is that any example files and directories not needed for the skill should be deleted, so the cleanup applies to whole folders as well as individual files.